Three outcomes are possible when you look up a test call on a Claude Enterprise MCP tunnel. It worked (`200` or `202` at request time), the member hadn't signed in yet (`401`, which is normal), or you need to trace the failure (any other value, or no line). The value is the MCP server's response, found in `status` on the line with the connector's hostname in `request_host`. Get those lines on Helm (install name `mcp-tunnel`) with:

```bash
kubectl -n mcp-tunnel logs -l app.kubernetes.io/component=gateway \
  -c mcp-proxy --prefix --tail=-1 --since=2m | grep "request completed"
```

or in the Docker Compose deployment directory with:

```bash
docker compose logs --since 2m mcp-proxy | grep "request completed"
```